**The HubSpot Sales plugin for Claude: an overview**

HubSpot Sales is a plugin in the Claude plugin marketplace, listed at claude.com/marketplace/plugins/hubspot-sales. Its stated purpose is to let a user "run your HubSpot sales workflow directly from Claude." It does this by adding skills to Claude, and the listing describes those skills as covering the full sales day.

The listing's summary line names seven HubSpot sales workflows:

1. contact import
2. call prep
3. daily brief
4. follow-up drafting
5. call logging
6. contact lookup
7. pipeline overview

Two of these get a fuller description that is wider or more specific than the short name suggests. Contact import is not limited to contacts: the plugin can bring both contacts and deals into HubSpot. The daily brief is described as a prioritised morning brief, so it is meant for the start of the day and is ordered by priority.

The plugin's relationship to HubSpot runs in both directions. It draws on HubSpot records for tasks such as looking up a contact or reviewing the pipeline, and it also sends work back. The marketplace listing states this in one sentence: "Everything writes back to HubSpot." By that claim, what a user does through the plugin in Claude is recorded in HubSpot and does not remain only in the conversation.